# The self-hosted Agent Proxy's listeners and lifecycle

Claude Code's self-hosted Agent Proxy opens two listeners with separate jobs. The first, set by `SELF_HOSTED_AGENT_PROXY_LISTEN_ADDR` (default `:8080`), carries the work: runners and sessions connect to it as to an HTTPS proxy. The second, set by `SELF_HOSTED_AGENT_PROXY_HEALTH_ADDR` (default `:8081`), reports status and must use a different port. This health listener speaks plain HTTP. It is best bound to `127.0.0.1`, or exposed only to monitoring, probes, and load balancer health checks.

Two paths on the health listener answer different questions. `GET /healthz` returns 200 for as long as the process runs. `GET /readyz` returns 200 once Anthropic has accepted a heartbeat from the proxy. With the default port, both can be checked from the proxy's machine:

```bash
curl -i http://127.0.0.1:8081/healthz
curl -i http://127.0.0.1:8081/readyz
```

The right response to a 503 from `/readyz` depends on how many copies are deployed. When several copies sit behind a load balancer, the balancer should take out the copy that answers 503. A lone copy should be kept in, because it goes on taking connections until it shuts down.

Three signals start a shutdown: `SIGTERM`, `SIGINT`, and `SIGHUP`. Requests already in flight get up to 15 seconds to finish, and the process exits within about 25 seconds. An installed request hook can extend the wait. The proxy then waits up to the hook's timeout plus 5 seconds, provided that this total is longer. A 30-second hook timeout, for instance, gives a wait of up to 35 seconds.